**Grouping sentences into chunks with Python**

Chunks of up to five sentences, with one sentence of overlap between neighbors, can be built for Retrieval Augmented Generation (RAG) by breaking the text at whitespace that follows `.`, `!` or `?`. Each group is rejoined with spaces, and the start position moves forward by the chunk size minus the overlap, which is four sentences at the defaults. The function that does this in Claude Academy's "Claude with Amazon Bedrock" course is `chunk_by_sentence`:

```python
import re

def chunk_by_sentence(text, max_sentences_per_chunk=5, overlap_sentences=1):
    sentences = re.split(r"(?<=[.!?])\s+", text)
    chunks = []
    start_idx = 0

    while start_idx < len(sentences):
        end_idx = min(start_idx + max_sentences_per_chunk, len(sentences))
        current_chunk = sentences[start_idx:end_idx]
        chunks.append(" ".join(current_chunk))

        start_idx += max_sentences_per_chunk - overlap_sentences

        if start_idx < 0:
            start_idx = 0

    return chunks
```